To show only Claude's text in a Ruby program while tool calls are handled automatically, loop over messages with `each_message` and keep the blocks that are `Anthropic::Beta::BetaTextBlock` objects. The object offering `each_message` is the Claude API Ruby SDK's tool runner (beta). It is built from a model, a token limit, the conversation and instantiated `Anthropic::BaseTool` subclasses such as `GetWeather.new` and `CalculateSum.new`, all passed to `client.beta.messages.tool_runner`.

```ruby
client = Anthropic::Client.new

runner = client.beta.messages.tool_runner(
  model: Anthropic::Model::CLAUDE_OPUS_5_6,
  max_tokens: 1024,
  tools: [GetWeather.new, CalculateSum.new],
  messages: [{role: "user", content: "What's 15 + 27?"}]
)

runner.each_message do |message|
  message.content.each { |block| puts block.text if block.is_a?(Anthropic::Beta::BetaTextBlock) }
end
```